**`mcp_resource_to_file` in the Anthropic Python SDK**

`mcp_resource_to_file` is a helper in `anthropic.lib.tools.mcp` that converts a Model Context Protocol (MCP) resource into a form that `client.files.upload` accepts. You read the resource from the MCP server first, then pass the converted value as `file`. The MCP helpers require `pip install anthropic[mcp]` and Python 3.10+. In this example, `client` is an `AsyncAnthropic` instance and `mcp_client` is an initialized MCP `ClientSession`.

```py
from anthropic.lib.tools.mcp import mcp_resource_to_file

resource = await mcp_client.read_resource(uri="file:///path/to/data.json")
uploaded = await client.files.upload(file=mcp_resource_to_file(resource))
```

A value that cannot be converted raises `UnsupportedMCPValueError`.